# How to Limit the Tools a Claude Code Slash Command Can Use

The `allowed-tools` field, written in the YAML frontmatter at the top of a Claude Code slash command file, restricts or specifies the tools available to that command. These steps follow the frontmatter reference in the plugin-dev plugin's command-development skill.

**1. Decide whether the field is needed.** It is optional, and a command without it inherits the conversation's permissions. The reference advises setting it only when the command's needs differ from those permissions.

**2. Choose a format.** The value is a string or an array of strings. One tool stands alone:

```yaml
allowed-tools: Read
```

Several tools can be separated by commas:

```yaml
allowed-tools: Read, Write, Edit
```

They can also be written as a YAML array, one item per line:

```yaml
allowed-tools:
  - Read
  - Write
  - Bash(git:*)
```

**3. Filter Bash.** A command filter in parentheses limits which shell commands may run. `Bash(git:*)` permits only git commands, `Bash(npm:*)` only npm commands and `Bash(docker:*)` only docker commands. A filter can go further and name subcommands:

```yaml
allowed-tools: Bash(git status:*), Bash(git diff:*)
```

The reference's guidance is to use a filter such as `git:*` and not `*`.

**4. Trim the list.** Be as restrictive as possible. The value `"*"` grants all tools, and the reference marks it as not recommended.

**5. Record the reasons.** Document why each specific tool is needed.